**`caller` on computer toolset blocks**

`caller` is an optional field on the computer toolset's tool use blocks in the Claude beta Messages API, for example on `BetaComputerScrollToolUseBlock` and `BetaComputerHoldKeyToolUseBlock`. Its type is `BetaToolUseCaller`, and it states which party invoked the tool call. Two cases exist: the model made the call directly, or a server tool made it on the model's behalf.

```
caller: optional BetaToolUseCaller
```